Two engineers at a travel startup disagree at a whiteboard. Their Model Context Protocol (MCP) server remembers what a client said on its first call and uses that to interpret later ones. Lena thinks this is fine for the new design as long as the memory is small, and Marcus is not sure.

MCP proposal SEP-2575, "Make MCP Stateless" (created 2025-06-18, status Final), settles it by adopting Wikipedia's definition of a stateless protocol. The receiver must not retain session state from previous requests. The sender transfers the relevant session state so that every request can be understood in isolation.

By that test, the amount remembered does not matter. If the server needs an earlier request to understand the current one, the client should send that information in the request. Both engineers should confirm exact requirements in the current MCP specification, because the SEP does not reflect later protocol changes.